**Plugins and marketplaces for Claude Code channels**

A plugin is the package that makes a Claude Code channel installable and shareable, and a marketplace is where you publish it. The channel itself is an MCP server that pushes events such as webhooks, alerts or chat messages into a session. Publishing to your own marketplace doesn't put the channel on the approved allowlist, so it still needs `--dangerously-load-development-channels` to run. Channels are in research preview, and organizations on Team or Enterprise must explicitly enable them.